Enterprise Frontier Safeguards (EFS) on Amazon Bedrock has its own procedure for companies that want to offer it to their customers, titled "Offer Enterprise Frontier Safeguards on Amazon Bedrock." It is used instead of the Claude Platform organization setup, in which a company accepts terms, checks access in the Claude Console, connects a bucket and creates workspaces. For other platforms, EFS availability is the starting point.